**Pricing a make-to-order job with traceable numbers**

When someone at a plant says "price this job," "what should we charge," or "the customer came back on price," the work needed is a make-to-order quote in which each figure can be followed back to its origin. The same is true of "build the quote" and "quote this RFQ" (request for quote). In the Claude for Manufacturing plugin, the skill written for these requests is `quote-build`, whose raw materials are the intake form for the inquiry, cost history and earlier jobs comparable to the new one.